An application that needs an inventory of its files on the Claude API, with names, sizes and creation times, requests a paginated list of file metadata. Each response holds one page: the metadata records, of type `BetaFileMetadata`, arrive in an array called `data`, and a cursor called `next_page` points to the page after it. The operation that produces this response is List Files in the beta Files API, reached with the HTTP method `GET` at the path `/v1/files`.